**Getting answers about Rave EDC, Data Connect and Clinical Data Studio in Claude**

A Medidata user with a question about a product like Rave EDC, Data Connect or Clinical Data Studio can query Medidata's platform documentation for the answer through Claude. The Claude marketplace listing for Medidata's MCP Connector for Claude calls this documentation tool Platform Help. It sits in the connector alongside a second tool, Predictive Site Ranking, which deals with clinical trial sites.